Noor administers Slack for a marketing agency on a Claude Enterprise plan. Several teams have routines that Claude runs on a timer, and she wants to know how many tokens those take, apart from everything else.

Claude in Slack is called Claude Tag, and its usage falls into spend categories. The agency's reporting job uses the legacy `GET /v1/organizations/analytics/usage_report` endpoint with a `read:analytics` API key, whose `claude_tag_categories[]` filter keeps only Claude Tag usage in the categories listed: `dm`, `engaged`, `monitoring`, `proactive` or `scheduled`. Usage without a category never matches. Noor asks for scheduled routines:

```
GET /v1/organizations/analytics/usage_report?starting_at=2026-05-04T00:00:00Z&claude_tag_categories[]=scheduled
```

To compare categories side by side, she uses `group_by[]=claude_tag_category`, which breaks out values per category. Were the job new, it should use `GET /v1/organizations/analytics/usage` in the Usage and Cost Analytics API.